**The tres-wallets-upload skill in the TRES Finance plugin**

TRES Finance publishes a plugin for Claude Code that covers blockchain accounting workflows, ledger management and transaction analysis. It is listed in the anthropics/claude-plugins-community repository on GitHub, and one of its skills, tres-wallets-upload, brings multiple on-chain wallets or exchange accounts into Tres Finance at once. Wallet details can come from a CSV or Excel file, or the user can type them in.

According to the skill's description, it should trigger whenever someone wants to add, onboard, import, upload or ingest wallets, or connect exchanges into Tres. Any request to "add wallets to Tres" qualifies. The skill has one stated compatibility requirement: the TRES Finance MCP server, at https://ai.tres.finance/mcp, must be connected.

The work runs through seven stages:

1. wallet type selection
2. input collection
3. validation
4. preview with an editable HTML table
5. exchange credential collection, only when the user is adding an exchange
6. user confirmation
7. batch creation via the TRES MCP API

An execution rule near the top calls the skill "a strict sequential checklist." Claude is told to take the steps in the exact order written, never skipping, merging or reordering them, and to confirm that each step is fully complete before starting the next. Three steps that involve API calls are singled out as mandatory: the schema fetch, the existing-wallet check and the batch mutation. The rule forbids dropping them to save time or because the results seem obvious, and it adds that if Claude catches itself about to skip a step, it should stop and execute that step first.